A company has begun operating in another jurisdiction, and its head of legal uses several legal plugins. She asks whether she must record the news separately in each.

One edit is enough. The `/corporate-legal:customize` skill, in the corporate-legal plugin of Anthropic's claude-for-legal repository, treats company name, industry, jurisdictions, practice setting and stage as shared-profile items. Claude is told to write such changes to a file shared across all 12 plugins:

```
~/.claude/plugins/config/claude-for-legal/company-profile.md
```

Because the edit reaches beyond corporate work, the skill also has Claude point out its scope with this note:

> This change affects all 12 plugins — any plugin that reads your jurisdiction footprint now sees [new value].

Her new jurisdiction would take the place of `[new value]` in that note.